Module documentation for Zoom's Meeting SDK on Electron falls into five groups in the reference set described by the partner-built Zoom plugin for Claude. One group covers auth and SDK bootstrap, another the meeting service and feature controllers, and a third the settings controllers. Raw data and advanced modules form the fourth, and generated JS wrapper documentation is the last. These groups are listed in `electron-reference.md`, titled Electron API Reference, inside the plugin's Meeting SDK skill in the anthropics/knowledge-work-plugins repository on GitHub.